Dismissal is the action for a Claude Managed Agents risk detection flag that turns out to be a mistake. It is carried out from a session's row: open the menu (⋯) on that row and click **Dismiss session**. A dismissal can't be undone, so the administrator should be sure that the flag is wrong before clicking.